TLS failures with a new or updated self-hosted Agent Proxy for Claude Code have a related setting. The proxy can go back to the TLS key exchange that earlier proxy releases used, both with hosts and with programs in sessions. This behavior is off unless you ask for it, since the default value is `false`. To turn it on, assign `true` to the environment variable `SELF_HOSTED_AGENT_PROXY_DISABLE_STRONG_TLS`, which the proxy reads at startup.

```bash
SELF_HOSTED_AGENT_PROXY_DISABLE_STRONG_TLS=true claude self-hosted-agent-proxy run
```